At a fintech startup, the engineering manager, Lin, found developers starting on different models depending on where they ran Claude Code. The starting model had been set twice: once by IT in a file on some laptops and once by an Owner in the admin console.

Anthropic recommends that Claude Enterprise organizations set the default model only in Organization settings > Models for consistent behavior across all Claude Code surfaces. Setting it in two places splits the result. A `model` value in `managed-settings.json` makes Claude Code CLI and IDE ignore the organization default, but the file applies only to sessions on devices that have it. Lin's fix is to drop `model` from managed settings and keep the default on the Models page. Developers need Claude Code CLI 2.1.199 or later to pick up the organization default.